**What the Softr connector for Claude does**

The Softr connector for Claude gives Claude direct access to the user's workspace in Softr, an AI app builder. Softr's Claude marketplace listing states the result of that access: a user can go from an idea to a working, published app in a single conversation. The work Claude can do in the workspace covers databases, applications and workflows.